The finance team's monthly report generator suddenly fails with HTTP 409. Mei, who built it, notices a pattern: calls that name the team's own custom skill for report formatting break, while calls that leave it out succeed. She starts checking the skill's name for typos.

On the Claude Messages API (`POST /v1/messages`), the specific cause is in the response body under `error.details.error_code`, and hers reads `skill_read_blocked_undecryptable`. It means that a custom skill the request names is stored under an encryption key state that the workspace cannot currently decrypt.

So the code points to how the skill is stored and what the workspace can decrypt right now, not to a spelling mistake. Mei stops editing the request and reports that the failure concerns the encryption key state under which the skill is stored.